Query parameters other than `page`, which carries the cursor, must stay fixed while you page through a Claude Tag API list. `include_inherited`, the parameter that chooses between stored and inherited values, is the concrete case: altering it between pages returns `400`. Its SDK spellings are `includeInherited` in Java and PHP and `IncludeInherited` in C# and Go. The Claude Tag API is in beta, and only Claude Enterprise organizations can use it.